**I want one of my Claude Code subagents to keep what it learns as I move between projects. Possible?**

Yes. Set this in the subagent's frontmatter:

```yaml
memory: user
```

While auto memory is on, the subagent stores its knowledge in `~/.claude/agent-memory/`, and that knowledge persists across all projects. Each time the subagent runs, the first 200 lines of its `MEMORY.md` index, capped at 25KB, load into its system prompt.

For memory that belongs to a single project, use `memory: project` instead. Project-scoped subagent memory lives in the project's `.claude/agent-memory/` directory.